Taped to a monitor at a translation agency is a hand-kept chart of which Claude model takes which reasoning mode. The engineer who maintains the agency's batch translation scripts updates it by sending test requests and noting which ones fail.

The Models API makes the chart unnecessary. For a given model, this field shows which thinking type values it accepts:

```text
capabilities.thinking.types
```

Thinking is the reasoning Claude does before it answers, and a request selects its type in `thinking.type`. Models differ in what they take. One that has only extended thinking, which is deprecated, returns a 400 `invalid_request_error` reading `adaptive thinking is not supported on this model` when asked for adaptive thinking.

The scripts can read `capabilities.thinking.types` before a run and choose a value from what it lists.